A textile mill's fabric-inventory assistant is deployed with Argo CD. Its developer paused automatic rollouts to fix a wrong hostname, the test call now passes, and she wants to know when to switch them back on.

In a domain or ID correction for a Claude Enterprise MCP tunnel, that comes last. At the start, automated sync is turned off because it deploys each edit immediately, and the corrected value must not be deployed yet. The current `setup.skip` value is also recorded and then set to `false`.

Both stay that way through the credential cleanup: revoking the setup tokens obtained for the correct tunnel, handling any wrong tunnel's tokens and certificate authority, and deleting a replaced connect token Secret. As the final step, she restores `setup.skip` to its recorded value and turns automated sync on again. Research preview tunnels need release 3.0.0 or later for this procedure.